Tomás automates releases for a game studio. His job uploads a new build of the team's Plugin and immediately tries to hand it to members, and that second step comes back with HTTP 409. He has been rerunning it by hand without knowing why it later works.

His Claude Enterprise organization has content scanning enabled. In that case the Update Plugin endpoint of the Claude Plugins API (`POST /v1/organizations/plugins/{plugin_id}`), which chooses the stored version served to members, refuses a version whose `content_scan.status` is `processing`. The response is a 409 with `error_code` `scan_pending`, meaning the scan is still running.

The fix is to retry once the scan finishes. His job should read `error.details.error_code` and retry only for `scan_pending`, since a 409 can also carry `skill_name_taken`. A request that succeeds pins the served version, which cannot currently be undone.